**The agent loop in production**

The Claude API agent loop (send messages with tools, run what Claude requests, return the results, continue while the stop reason is `tool_use`) has the same shape in production as in a mock weather demo. One example is a compliance agent behind an auto-review endpoint. It reads a structural report, looks up the relevant building codes through a tool, and writes risk findings to a database one by one. Three things differ from the demo: real tools replace the mock lookup, results stream to the UI as server-sent events, and findings are persisted to a risk-finding table.